# Claude Managed Agents on Amazon Bedrock: how the pieces fit together

Amazon Bedrock offers Claude Managed Agents as a beta. AWS runs the offering and sends the bill. An application addresses its requests to Amazon Bedrock and signs each one with AWS credentials.

An agent comes with built-in tools, known together as its agent toolset. On Amazon Bedrock these tools execute in a sandbox, and the sandbox is located in one of two places: your own AWS account or your own machine. The choice is made session by session, so two sessions can use different sandboxes.

Three AWS services work with Claude Managed Agents on Amazon Bedrock, and each has a separate job:

| AWS service | Job |
| --- | --- |
| Amazon Bedrock AgentCore Runtime | Executes the built-in tools inside your AWS account, with a separate container for every session. |
| Amazon Bedrock AgentCore Gateway | Supplies the agent's MCP tools, among them AWS's Web Search Tool. |
| Amazon EventBridge Scheduler | Can launch sessions on a schedule. |

Two controls govern access to the MCP tools that AgentCore Gateway supplies. One is the IAM role that the session runs as, and the other is the authorization of the gateway itself.

Anthropic's general guides to Claude Managed Agents are written for the Claude API, and the Amazon Bedrock version departs from them in places. For example, web search and web fetch are not available in the agent toolset on Amazon Bedrock, and there is no environments API. Before following a step from one of those guides, check whether Amazon Bedrock handles it differently.